Putting a copied design online at a free weinc.app address, or attaching the user's own domain to it, is something Claude can do on the user's behalf. According to WeInc's listing, the user's approval comes before anything is made public. The plugin that gives Claude these abilities is WeInc's Copy Any Design.